`.webSearch` and `.webFetch` are server-side tools, run on Anthropic's infrastructure, in the beta Swift package Claude for Foundation Models (OS 27 betas). Both accept an optional `maxUses` and a `domains:` filter. The filter has three forms: `.unrestricted`, which is the default, `.allowing([...])` and `.blocking([...])`. The model below sets `maxUses` to 5 and passes no filter, so `.unrestricted` applies; `auth` is the app's credential.

```swift
let model = ClaudeLanguageModel(
  name: .sonnet5,
  auth: auth,
  serverTools: [.webSearch(maxUses: 5)]
)
```